**Measuring skill usage in Claude Code**

Skills in Claude Code can be run by a user as a `/` command or called by Claude through the Skill tool, and OpenTelemetry captures both paths in one event. To compare triggers, group by `invocation_trigger`, whose values are `"user-slash"`, `"claude-proactive"` and `"nested-skill"`. To compare load locations such as `"bundled"`, `"userSettings"`, `"projectSettings"` or `"plugin"`, group by `skill.source`. Workflow skills stand out because only they carry `skill.kind`, set to `"workflow"`. The event to query is `claude_code.skill_activated`.